**Where to go when you can't switch it off**

A developer at a travel booking company is winding down an internal tool that consumed Claude activity events. The last item on his checklist is to stop the recording, but he can't change the setting. He has started looking for a workaround in his cleanup script.

The setting is the **Compliance API** toggle, which both enables and disables the Compliance API. When an organization can't turn off the Compliance API, the next step is to ask its Anthropic account team or Anthropic support at https://support.claude.com.

One known cause is Enterprise Frontier Safeguards: a Claude Console organization with it can't turn off the Compliance API itself, because Safety Cases and Access Transparency need it. Before asking, he should confirm that the company accepts the gap, since activity and transcripts not captured during an off period can't be recovered.